**Three extra points of saving, and where they came from**

A team comparing Anthropic's triage results will see prompt caching save 83% on Claude Sonnet 5 and 86% on Claude Sonnet 5.5, the latter at list prices as of October 12, 2026 and between 86% and 87% in each of three sessions. Billing those newer sessions' cached reads at $0.20 USD per million tokens, the rate Claude Sonnet 5.5 launched with, brings the figure down to 82%, below the older model's result. What lifted the saving was therefore Claude Sonnet 5.5's reduced cache-read price.